**Q: We get supplier invoices all day and I'm curious how far Claude can take one in Arfiti. Does it just read the document, or does it go on to code it too?**

It goes further than reading. The Arfiti plugin's arfiti-bill-processing skill handles one incoming vendor bill end to end, and the plugin's listing in the Claude marketplace says it does so through the MCP tools only, the tools reached over Arfiti's connector. The skill reads the bill document, then finds the vendor or delegates that step. After that it chooses accounts and tax codes, drawing on sources that include vendor defaults and history. The unit of work is a single bill.